A developer is building a tool that drafts long grant proposals for small nonprofits. The drafts keep cutting off mid-sentence at the output limit, and her workaround is to send "please continue" and glue the pieces together.

Resumable Messages fits this problem. It is an optional beta feature of the Claude Messages API, with the beta header `resumption-2026-10-08`, that lets an application resume a turn that paused. Supported models include `claude-opus-5-5` and `claude-sonnet-5-5`, and it works with or without streaming.

When a response pauses at `max_tokens` or the server timeout, she reads `content`, which holds the complete blocks, and then checks `stop_details.resumption`. This value means that she can resume:

```json
{"type": "available", "token": "..."}
```

Her code tests for `available` specifically, because new types can be added. The unfinished block appears in `incomplete_content` for information only, and she does not send those items back in `messages`.